**Q: Which credentials and IDs does `ant` need for Claude Models on Google Cloud (Anthropic managed)? Should I start with `ant auth login` like usual?**

Skip it. For Claude Models on Google Cloud (Anthropic managed), the `ant` CLI authenticates with Google Application Default Credentials, so neither `ant auth login` nor an API key is involved. Once those credentials are set up, give the CLI two values: your project ID and your workspace ID. You can pass them as flags, `--google-cloud-project` and `--google-cloud-workspace-id`, or as environment variables:

```bash
export ANTHROPIC_GOOGLE_CLOUD_PROJECT=<project-id>
export ANTHROPIC_GOOGLE_CLOUD_WORKSPACE_ID=<workspace-id>
```

Afterwards, run `ant auth status` and check that the `Google Cloud` row carries the `(active)` mark.